At an equipment rental company, a developer builds a Claude API assistant that works out service dates from notes such as "inspect 140 days after delivery." His first version leaves the counting to Claude, and a coworker rechecks every result against a wall calendar.

The better fit is tool use, which lets Claude ask the application to run a function. Claude isn't perfect at date and time addition, so an application that calculates dates should give it a tool for that work. The Python reminder system in the Claude Academy course "Building with the Claude API" includes `add_duration_to_datetime` for this reason. Its schema, `add_duration_to_datetime_schema`, goes in the request's tools list, and the router function `run_tool` gets a case for it:

```python
    elif tool_name == "add_duration_to_datetime":
        return add_duration_to_datetime(**tool_input)
```

In the course example, this tool returns "Monday, June 27, 2050 12:00:00 AM" for 177 days after January 1, 2050.